**Worked example: pausing on a tool call and resuming (TypeScript Agent SDK)**

A developer wants a person to look at certain tool calls in the app's own interface. A `PreToolUse` hook returns `permissionDecision: "defer"` for those calls. The result then has `stop_reason: "tool_deferred"`, and `deferred_tool_use` holds the pending tool's `id`, `name` and `input`.

```typescript
import { query } from "@anthropic-ai/claude-agent-sdk";

// The PreToolUse hook configuration is omitted here.
for await (const message of query({ prompt: "Clean up the build directory" })) {
  if (message.type !== "result") continue;
  console.log(message.terminal_reason, message.total_cost_usd);
  if (message.subtype === "success" && message.deferred_tool_use) {
    const { id, name, input } = message.deferred_tool_use;
    console.log(message.session_id, id, name, input);
  }
}
```

The app displays the request, keeps the `session_id`, and resumes with that same `session_id` to continue.

Resuming affects the accounting. The second call's `modelUsage` counts the per-model totals restored from the session's earlier calls, and `total_cost_usd` includes the restored totals too, since it covers the same calls and resets at the same points. Adding the two calls' figures would count the first call twice. Streaming-input sessions need similar care: totals are cumulative across turns, so the latest result is the one to read. The cost is a USD estimate, not a billing statement.

The logged `terminal_reason` states why the loop ended. Its possible values are:

- `"completed"`, `"max_turns"`, `"budget_exhausted"`, `"background_requested"`
- `"tool_deferred"`, `"tool_deferred_unavailable"`
- `"hook_stopped"`, `"stop_hook_prevented"`
- `"aborted_streaming"`, `"aborted_tools"`
- `"blocking_limit"`, `"rapid_refill_breaker"`, `"prompt_too_long"`
- `"image_error"`, `"model_error"`, `"api_error"`, `"turn_setup_failed"`
- `"malformed_tool_use_exhausted"`, `"structured_output_retry_exhausted"`